**Pairing-session transcript: a second profile showed up during EFS setup**

Two developers are preparing a flashcard app for Enterprise Frontier Safeguards (EFS) on Claude Platform. Their company holds the key and bucket and answers No about its end users, so one user profile covers the whole app.

**Amara:** Setup just made another user profile. Should I swap its ID into our config?

**Jonas:** Does the profile that we already have carry approval for the whole application?

**Amara:** It does.

**Jonas:** Then we leave the config alone. A profile with that approval stays in use even when setup creates another one.

**Amara:** What would we have done with no approved profile?

**Jonas:** That turns on whether the Claude Console asked about our end users. It might ask when the workspace is created with EFS on, or when EFS gets turned on for it. If it asks, answering **No** with EFS selected creates or selects the profile, and we'd wait for Anthropic's approval.

**Amara:** And when there's no question?

**Jonas:** We'd create an `application` user profile and request EFS approval for it. Turning on EFS with the Admin API leads to that same route.

**Amara:** So where are we in the overall sequence?

**Jonas:** There are four stages. The organization gets set up first, with the Claude Console used for the workspace step. Next comes one user profile approved for the whole application. After that, its ID goes on every request. Last, we verify with test requests before real traffic. The first two are finished, so the ID on requests is today's job.